The Compliance API gained support for Claude Tag sessions in an Anthropic changelog entry dated November 3, 2026. According to that entry, the API returns transcripts of Claude Tag sessions that were started in Slack. The capability was announced as a beta, and the account type it applies to is Claude Enterprise. Anthropic's summary line for the change reads: "Transcripts of Claude Tag sessions started in Slack, with the key and scope you already use."